**Runbook: an automatic resume failed on an Anthropic Go SDK message thread**

*Scope.* Message threads (beta) store a conversation on the server. When the client has `betaresumption.WithResumes` or `ResumeIf`, a thread resumes a turn that stopped early without being asked. Use this runbook when such an automatic resume fails, or when your code leaves its stream.

*Cost of trying again.* The next attempt does not pick up where the resume stopped. It starts the call from the beginning, so the output is billed a second time and tools can run a second time. Consider whether repeating those tools is acceptable before you retry.

*State the thread still holds.*
- The container of the interrupted call.
- That call's `System` and `Tools`, only if it was the call that created the thread.

*Steps before the retry.*
1. Establish whether the interrupted call started the container. If it did, clear `thread.Params.Container`. For a container that has `Skills`, set `thread.Params.Container` to just its `Skills`.
2. Gather the call's remaining params and its request options. The thread does not keep them, so they go on the retry.
3. Deal with any token you set on the thread. Repeating a `Send` that had messages requires setting the token again. Replacing the history requires clearing it.

*A cause to rule out.* Middleware executes again on every resume. If it edits the request body differently each time, for example by adding a timestamp to `System`, the API rejects most such edits.